**`CLAUDE_CODE_PROVIDER_MANAGED_BY_HOST` and model precedence**

`CLAUDE_CODE_PROVIDER_MANAGED_BY_HOST` is set by platforms that embed Claude Code. On those platforms, the host's model configuration takes precedence over managed model settings. One managed control survives: `availableModels`, the allowlist that administrators use to restrict which models users can select, stays in force unless the host supplies an allowlist of its own.